**Q: Our Claude support bot already has embeddings-based retrieval. Can I just index account balances too so it can answer "how much do I have right now?"**

No. Embedding-based Retrieval Augmented Generation (RAG), which converts information to vectors and retrieves the relevant pieces per query, is not sufficient when a question needs real-time information. Account balances are one such case, and policy details are another.

Choose tool use for these queries. With client-side tool use, you define a tool, Claude signals that it should be used and with which arguments, and your application runs it and returns the result. That lets a Claude customer support chatbot give accurate, real-time responses to questions about live data.